**Q: If Claude states something confidently, I can assume it's correct, right?**

No, a confident tone doesn't guarantee accuracy. Claude occasionally generates information that is plausible but incorrect, and this happens especially with specific facts or niche topics. For high-stakes work, check the key facts independently before you rely on them. You can also ask Claude to cite its sources or to indicate its confidence level in what it has told you. Enabling web search helps too, because it grounds Claude's responses in current information.